A user who connects Claude to Railway may ask how far Claude can reach and what stands in front of a destructive action. Reach is bounded by the user's Railway account, since only the projects and workspaces accessible to that account are in scope. A destructive action needs explicit confirmation first. Both safeguards are described in the Claude marketplace listing for the Railway connector.